The beta identifier `fallback-credit-2026-07-01` enables fallback credit, which makes it cheaper to retry a refused Claude Messages API request on another model. It belongs on two calls: the original request and the retry. In the Python SDK it goes in the `betas` list of `client.beta.messages.create`:

```python
response = client.beta.messages.create(
    model="claude-opus-5-5",
    max_tokens=1024,
    messages=messages,
    betas=["fallback-credit-2026-07-01"],
)
```

The retry to the fallback model repeats the same `betas` value and adds the token that the refusal returned.